**How do I get a Cowork skill to run automatically on a set day?**

Claude Cowork offers two ways in: type `/schedule` in the prompt, or open Scheduled in the Cowork sidebar. For variance commentary, which is due the same day every close, you could enter:

```
/schedule Every Monday at 9am, if a new actuals file is in FY26-Close, run /variance-analysis against it and write the draft to that folder.
```

Here `/variance-analysis` is the Finance plugin skill, which you may have customized, and `FY26-Close` is the close folder. The result is a scheduled task set for every Monday at 9:00am that runs the skill against the latest actuals and writes the draft commentary to the same folder.